Hana is reviewing two pull requests: one shows Zoom Video SDK participants in a WinForms app, and the other does so in WPF. She wants a short list of techniques to look for in each.

For WinForms, the Zoom plugin's `video-sdk/windows` skill names three C++/CLI patterns. `gcroot` stops the garbage collector from collecting managed references held in native code. The Finalizer, paired with a destructor, handles cleanup. `LockBits` manipulates images and is, according to the skill, 100x faster than `SetPixel`. As production concerns for WinForms, the skill lists `IDisposable` and thread safety.

For WPF, the extra step is converting a Bitmap to a BitmapSource. There the skill names `Freeze()` and `Dispatcher`, the latter being WPF's thread marshaling mechanism, where WinForms uses `InvokeRequired`. All of this is covered in `examples/dotnet-winforms/README.md`, including its Production Quality Review part.